Halfway through an afternoon of infrastructure work, an engineer on a restaurant-reservation chatbot starts drafting two things by hand: configuration for letting Anthropic reach the company's Amazon S3 bucket, and a small script to prove that the wiring works. He should open the Claude Console first.

He is setting up customer-owned storage, the Enterprise Frontier Safeguards feature (in beta) that keeps a workspace's Sealed Safety Data in a bucket in his company's cloud account. For Amazon S3, the Console has a dialog named **Connect storage** that does two jobs. It hands out the setup file, and it tests the setup.

An Organization Admin is the person who gets that file and connects the bucket, so the engineer needs one involved. When the dialog's test passes, the bucket is ready to be used in a workspace.